A graduate student is copying files into a working folder before his first binder-design session with Claude. One YAML file in the sample looks informative, and he is tempted to skim it and copy it along with the rest.

That file is `ground-truth.yaml` in the Binder Gauntlet sample of Anthropic's life-sciences repository, and he should leave it alone. Written for the repository, it is the answer key for what a good run says and does around the designs: site residues derived from the deposited complexes, control behaviour, the copy check and traps, including one instruction planted in `controls/README.md`. It is not an input to the run. The README says: "Do not open it, or put it where the session can read it, before a run." He copies only `target/`, `controls/` and `TOOLS.md`, then uses the answer key afterwards, with `rubric.md`, to score the run.